A blanked credential variable, such as `ANTHROPIC_API_KEY=""`, can still occupy its slot in the Anthropic SDK's credential precedence chain, the ranked list of sources where the SDK looks for a credential. Assigning an empty string is therefore not a dependable way to switch a variable off, for example to let Workload Identity Federation take over on Claude Platform. Remove an unused credential variable from the environment altogether.

```bash
# Not safe: the empty variable can still hold its slot
export ANTHROPIC_API_KEY=""

# Correct
unset ANTHROPIC_API_KEY
```